`inferenceBedrockAwsDir` names the folder that holds the AWS files for Claude Desktop on Amazon Bedrock. Pointing it at a folder outside the user's home directory, and moving the device's AWS files into that folder, keeps new SSH sessions from using the host's AWS profile across the whole deployment. SSH sessions are then refused unless a launcher on the host starts Claude Code. The option doesn't suit a single sign-on profile, because that kind of profile must stay in `~/.aws`.